The cache hit rate in Claude Code reflects how much of each request is served from the prompt cache, and it rises as mid-task changes become fewer. Two habits help. The first is choosing the model and the effort level at the start of a session. The second is holding `/compact`, the command that compacts the conversation, for natural breaks between tasks.